An `event_delta` in Claude Managed Agents (beta) carries one fragment of a reply that is still being generated:

```json
{
  "type": "event_delta",
  "event_id": "sevt_01abc...",
  "delta": {
    "type": "content_delta",
    "index": 0,
    "content": {
      "type": "text",
      "text": "Here is the summary"
    }
  }
}
```

The top-level `event_id` names the event being extended. Inside `delta`, `type` is `content_delta`, `index` gives the position of the content block, and `content` is an object whose `type` is `text` and whose `text` is the new fragment.